A contractor building a support-ticket router for a bicycle retailer has full control of the company's SPIRE deployment, which issues SPIFFE workload identities. Before scheduling the Claude API integration, she asks what access she needs on Anthropic's side.

Administering SPIRE covers only part of the work. Setting up Workload Identity Federation (WIF) for SPIFFE also requires permission, in the Claude Console for the retailer's Anthropic organization, to create three kinds of object: service accounts, federation issuers and federation rules.

The federation issuer is the registration that Anthropic matches against the `iss` claim of a JWT-SVID, the workload's signed identity token. The federation rule matches the router's SPIFFE ID, a URI of the form `spiffe://<trust-domain>/<path>`. The contractor should have permission to create all three and be familiar with these WIF concepts before beginning.